Nested repository skills in Claude Managed Agents are skills stored below the repository root, such as `packages/foo/.claude/skills/lint/SKILL.md`. They are found lazily and aren't announced at session start. Once the agent reads a file under `packages/foo/` with the built-in `read` tool, the harness notices the nested `.claude/skills/` directory and surfaces `lint` for the rest of the session. Reading the same file through bash with `cat` doesn't trigger this. Repository skills are a beta capability of `anthropic_cloud` environments.